**The life of a GitHub-connected session in Claude Managed Agents, in four stages**

A session in Claude Managed Agents (beta) is a stateful resource with its own sandbox. Each stage of its life permits different changes to its GitHub setup.

**Stage 1: creation.** The developer decides which code the agent sees. The `resources` array, spelled `Resources` in C# and Go, takes entries of type `github_repository`, and every extra entry mounts one more repository in the sandbox. The creation response gives each resource an `id` (`ID` in C# and Go).

**Stage 2: work.** An agent that declares the GitHub MCP server can create branches, commit changes and push them, which is how it gets to a pull request. The developer does not have to wait for the outcome: the session event stream allows following the agent and steering it while it opens the pull request.

**Stage 3: maintenance.** The authorization token of a mounted repository can be rotated on the existing session by updating the resource through its `id`. A developer who did not save the `id` at creation can fetch it from `GET /v1/sessions/{session_id}/resources`. The set of repositories is a different matter. Repositories are attached for the lifetime of the session, so adding, removing or replacing one means creating a new session. GitHub repositories are cached, which makes later sessions on the same repository start faster.

**Stage 4: afterwards.** The transcript remains stored until the developer deletes it. GitHub access in Managed Agents is not eligible for zero data retention (ZDR), with self-hosted Managed Agents under Legacy ZDR as the exception.